**Q: I'm brand new to this and just found MakeBox for GoHighLevel in the Claude marketplace. There are a bunch of skills with similar names. Which one handles getting connected, and does it check anything before it touches my CRM?**

The one you want is `makebox-ghl`, the skill with no suffix on its name. In the MakeBox for GoHighLevel plugin, it sets up and uses the MakeBox GoHighLevel MCP (Model Context Protocol) connection. Its description also puts a step ahead of any live tool use: it identifies the selected GoHighLevel location, the subscription and the relevant CRM task first. The suffixed skills, such as `makebox-ghl-agency` and `makebox-ghl-calendar-sales`, cover narrower areas like agency-level resources or calendars and sales pipelines.